**Recognizing an increase request in Claude API JSON**

A JSON body whose `type` reads `"spend_limit_increase_request"` is what the Claude API's example shows for a successful (200) retrieval of a spend limit increase request. Beside `type`, that example body carries `id` and `status`, the timestamps `created_at` and `resolved_at`, the objects `actor`, `resolved_by`, `resolution` and `spend_summary`, and the string `period`. The Get Spend Limit Increase Request endpoint names this return value a `SpendLimitIncreaseRequest` object.